Hiro is writing automation for an insurance firm's IT desk. Whenever a connector is reopened to staff requests, his code should post a line to the team chat saying which connector it was. He wants to take that from the server's reply.

The Delete Connector Request Block endpoint, `DELETE /v1/organizations/connector_request_blocks/{directory_connector_id}`, removes an organization's block on requests for one directory connector. It is part of the beta Connectors API for Claude Enterprise organizations. On success it returns HTTP 200 with a `BetaDeletedConnectorRequestBlock` object:

```json
{
  "directory_connector_id": "directory_connector_id",
  "type": "connector_request_block_deleted"
}
```

The object has two fields. `type` is always `connector_request_block_deleted`. `directory_connector_id` identifies the directory connector whose block was removed; the value above is a placeholder, and a real ID is prefixed `mcpd_`. Hiro's code reads that field for its chat message, which says that members can ask again and that the connector has not been enabled.